**Change review: restricting models in a Claude Enterprise organization**

A new admin drafted a plan for the organization's model access settings, the Enterprise plan controls in Organization settings > Models that govern which Claude models and effort levels members can select. An Owner reviewed it step by step.

> **Plan step 1:** Switch off a non-Haiku model's toggle under Model access and save.

**Review:** The order needs fixing. Open the role dropdown and deselect the roles first, then switch the toggle off and click "Save." Also check whether a custom role uses this model as its default. If one does, a prompt will ask for a different default, and the change can't be saved before that is done.

> **Plan step 2:** Enable another model by switching its toggle on.

**Review:** Incomplete. After the toggle is on, use the role dropdown to select the roles that can access the model, then click "Save."

> **Plan step 3:** Lower the organization's effort cap on a model, then edit each custom role whose cap is higher.

**Review:** The second half is unnecessary. Once the maximum is chosen in the model's effort level dropdown and saved, any custom role with a higher cap for that model is lowered to match.

> **Plan step 4:** Leave the engineering role above the new cap as an exception.

**Review:** Not possible. The organization setting is the ceiling, so no custom role can allow an effort level above it or grant a model the organization has disabled. To give engineering more effort than other custom roles, keep the organization cap high and lower the caps on those other roles.